**Finding a part of the Claude Code transcript by searching**

When you want to reach a specific kind of message in a long Claude Code session, search the terminal's scrollback for its label. Screen reader mode, the plain-text interface you opt into, puts a spoken label at the start of each message. To find a file edit or a command that ran, search for `tool:`. Claude's answers are under `claude:`, its thinking is under `thinking:`, and the messages you wrote yourself are under `you:`.